**Q: I'd love to copy the cell type annotations from an atlas onto my own cells with scArches. I figure any scvi-tools reference model will do, even a plain SCVI one?**

A plain SCVI model does not meet the requirement. The scArches reference in the scvi-tools skill of Anthropic's bio-research plugin says that for label transfer the reference must be a scANVI model trained with labels. With such a model loaded, you prepare the query (your new data), create a query model from the reference, and fine-tune it with `max_epochs=100` and zero weight decay.

```python
reference_scanvi = scvi.model.SCANVI.load("scanvi_reference/")

adata_query.layers["counts"] = adata_query.X.copy()
adata_query = adata_query[:, reference_scanvi.adata.var_names].copy()

scvi.model.SCANVI.prepare_query_anndata(adata_query, reference_scanvi)

query_scanvi = scvi.model.SCANVI.load_query_data(
    adata_query,
    reference_scanvi
)

query_scanvi.train(
    max_epochs=100,
    plan_kwargs={"weight_decay": 0.0}
)
```